**Preview content that stopped loading in the Code tab**

A preview page in the Code tab of a third-party Claude Desktop deployment may load from loopback addresses yet block content from other hosts, with a notice. That occurs when `builtinBrowserEnabled` is off, its default, and the host isn't on the organization's list. An empty list has this effect too, while `*` or an unset list doesn't. The list is `coworkEgressAllowedHosts`, which previews began to follow in v6.6395.0 on 2026-11-17.